Warp's improver agent, the scheduled observer that turns human feedback into edits to another agent's base skill, produces updates that consist entirely of a skill file. Skills are file-based encodings of knowledge kept out of the raw prompt, and because the whole change is such a file, it moves through the normal code-review workflow. In Warp's issue triage example, the improver's pull request arrived with a description explaining which feedback signals prompted the change and what it altered.